Blank replies started appearing in a parcel-tracking assistant after it moved from Claude Haiku 4.5 to Claude Haiku 5.5. The code displays whatever comes first in the Messages API response, and it calls a lookup tool for shipment status. Nothing in its requests mentions thinking.

On Claude Haiku 5.5, adaptive thinking is on even when a request leaves `thinking` unset. A response can therefore begin with thinking blocks, the content blocks for the model's reasoning, and the answer comes later. Two fixes follow. The display code should pick content blocks by their `type` field, not by position. When the app returns the lookup tool's results, it should pass the `thinking` blocks back unmodified.

Should the developer want no thinking at all, it has to be switched off explicitly:

```json
"thinking": { "type": "disabled" }
```